# Document limit and history limit in Claude Code managed settings, compared

Two of the five error codes in the beta Claude Code Managed Settings API concern how much an organization has stored. They are `settings_document_limit_exceeded` and `settings_history_limit_exceeded`, and both come with HTTP status 400. The other three codes are `cmek_feature_unsupported` (400), `rbac_group_order_limit_exceeded` (400) and `rbac_group_managed_settings_not_found` (404). Every error carries a `details` object of a matching type that repeats the same `error_code`.

| | Document limit | History limit |
|---|---|---|
| Error code | `settings_document_limit_exceeded` | `settings_history_limit_exceeded` |
| Details type | `BetaSettingsDocumentLimitExceededErrorDetails` | `BetaSettingsHistoryLimitExceededErrorDetails` |
| What is capped | Settings documents, counting unused ones | Stored versions of the organization's settings documents |
| Remedy | Remove or free a document | Contact support |

The document limit has remedies inside the organization. An owner can remove unused documents in claude.ai. Deleting a group's settings or clearing the default settings also frees a document, provided that nothing else uses it.

The history limit has no such remedy, because nothing in the API or in claude.ai lowers the count of stored versions. At this limit, the organization is refused when it tries to create or delete group settings, create or clear the default settings, or reorder groups. Changing the managed settings mode still works, unless the change would copy the organization settings into a new default.

The two limits also interact. Once an organization at its document limit has reached its history limit as well, none of the ways to remove or free a document works.